`organization_data_location_unknown` should go straight to a client's do-not-retry list. The Compliance API returns this error code on a 503 from the project delete and the file delete of the new projects experience, with this message:

```text
Anthropic cannot establish where an organization's data is stored, so nothing was deleted.
```

Its `x-should-retry` response header is `false` in every case, and resending the delete yields the same response. An earlier call might already have deleted the project, so check that first. For content that still needs removal, contact your Anthropic representative and include the `request-id` response header.